The `status` object that the Admin API returns for a customer-owned Amazon S3 bucket in Enterprise Frontier Safeguards (beta) includes two check fields when `status.type` is `available`, `active`, or `draining`. `healthy` says whether the latest check passed, and `last_checked_at` says when it ran. They are set when the bucket is activated and when it passes Anthropic's check before being attached as `safeguards_storage`. On Claude Platform, a daily check that reaches a result sets them too. A check without a result leaves them unchanged, so don't rely on them alone.